Shift leads at a commercial laundry tweak a machine-fault assistant from a tablet. To stop them clobbering each other, the developer built a lock: a shared flag that someone sets before editing and often forgets to clear.

Claude Managed Agents offers optimistic concurrency instead, and it is the recommended default for updates, fitting interactive callers like these. The tablet reads the agent with `GET /v1/agents/{id}`, remembers `.version`, and sends that number (it must be >= 1) in `POST /v1/agents/{id}`:

```json
{"version": 8, "system": "Diagnose washer and dryer fault codes step by step."}
```

If another lead saved a change in the meantime, 8 no longer matches and the API returns 409. The mismatch alone triggers it, even when the submitted fields are identical to what is now stored. The tablet should re-read the agent and retry with the current number.